Upload, list and delete are the Claude Files API operations that cost nothing. The charge arrives when a stored file is put to use: once a Messages API request references the file by `file_id`, the file's content in that message is billed as input tokens. Uploading is therefore free, but having Claude read the uploaded content is a normal input-token cost.